**Latest-response usage versus a session total**

The usage figures of the most recent API response can be read from a context usage report in the Python Agent SDK. They describe that one response and do not accumulate over the session, so treating them as cumulative session usage is a mistake. In the `ContextUsageResponse` that `get_context_usage()` returns, these figures sit under the optional key `apiUsage`.

```python
# usage is the result of ClaudeSDKClient.get_context_usage()
latest = usage.get("apiUsage")  # latest API response only; may be None
```